**Idle events can repeat a call**

An idle event (`session.status_idle`) in Claude Managed Agents (beta) can list tool calls that are waiting for an answer. In a session with async tools, where the agent keeps working while calls run, several idle events can list the same call. A client that executes everything on each list risks repeating a tool run. Act on the call's own event, such as `agent.custom_tool_use`, and run each call only once.